**`webhook-id` in MCP Events deliveries**

`webhook-id` is the header that identifies a delivered webhook message in the MCP Events extension (SEP-3415, created 2026-10-05). The server generates it as a high-entropy value made only of ASCII letters, digits, `_` and `-`. It is unique per message, meaning one event on one subscription or one control envelope (a non-event body such as `gap`), and it is reused across retries of that message. Control envelopes use the form `msg_<type>_<random>`. A server MUST NOT derive `webhook-id` from `eventId`.